**Languages in Claude's voice mode**

Claude's voice mode began speaking many more languages with the beta update Anthropic announced on July 23, 2026. The languages named in the announcement include French, German, Hindi, Indonesian, Italian, Japanese, Korean, Portuguese and Spanish. Every available language is included on the Free plan, so a user does not need a paid plan to use them in voice mode.